**`client.beta.organization.connectors` (Anthropic Python SDK, beta)**

`client.beta.organization.connectors` is the beta resource in the Anthropic Python SDK for reading an organization's connectors. It has two methods. `retrieve(connector_id, **params)` sends GET /v1/organizations/connectors/{connector_id} and returns one `BetaConnector`. `list(**params)` sends GET /v1/organizations/connectors and returns a `SyncPageCursor[BetaConnector]`, a page type whose items are `BetaConnector` objects. In the code below, `client` is the SDK client and `connector_id` holds the ID of a connector.

```python
connector = client.beta.organization.connectors.retrieve(connector_id)  # BetaConnector
page = client.beta.organization.connectors.list()  # SyncPageCursor[BetaConnector]
```